**Q: I'm new to this and things in the Research Desk workshop just seem to go quiet. What does it mean if saying hello does nothing, or if a ticker never shows up in the scorecard table?**

Those have separate causes in Anthropic's Research Desk workshop (`research-desk` in `anthropics/cwc-workshops`). A silent hello points to the first two stubs: TODO 1 sends the `user.message` event and TODO 2 connects the event stream. The dev-server log shows the TODO error. Fill them in, then restart `npm run dev`.

A missing scorecard means that ticker's analyst session produced no valid `scorecard.json`. The dispatch card shows the failure, and its session link shows what the analyst actually did.